Rafael built an internal status page that paints every true setting green and labels it "allowed". A backend developer complains that she cannot create her own hosted workspace for coding in the cloud, yet the matching row is green.

The status page has the meaning backwards. In the Compliance API's effective organization settings (`GET /v1/compliance/organizations/{organization_id}/settings`), `claude_code_personal_environments_disabled` reports whether members are blocked from creating personal Anthropic-hosted environments for Claude Code and from starting cloud sessions or scheduled tasks in them. The matching admin setting is "Allow members to create personal environments", and the API value is true when that admin setting is off. True therefore means blocked. Rafael should invert this value before showing it under the admin label, and the developer's complaint is consistent with what the API returned.